**Q: If my lesson comes from OpenSciEd, can the tiered worksheets just reuse its investigation prompts word for word?**

No. The copyright guardrail in Anthropic's k12-lesson-differentiation skill tells Claude to always write original content. When the source lesson draws from a named curriculum, IM (Illustrative Mathematics) or OpenSciEd, Claude may use it only to understand structure, scope, task context and standards alignment. The skill forbids reproducing student-facing text, activity narratives, investigation prompts, comprehension questions or problem contexts verbatim from curriculum materials. Investigation prompts are on that list, so your tier documents are meant to carry newly written ones. Each subject reference file also has a **Copyright** line with details specific to that subject.